A developer adds a spending tile to the admin panel of a veterinary appointment assistant. The tile reads $12,500 for a small pilot, about a hundred times what anyone expected.

The value was in cents. On `GET /v1/organizations/analytics/cost`, part of Claude Platform's Usage and Cost Analytics API (beta), the cost fields are decimal strings in cents, so `"12500"` means $125. There are two such fields: `amount` is the cost after discounts and before credits, and `list_amount` is the list price. In Python, with `row` as one item from the response's `data`:

```python
from decimal import Decimal

dollars = Decimal(row["amount"]) / 100
list_dollars = Decimal(row["list_amount"]) / 100
```

The tile should show `amount` for discounted cost and `list_amount` for the undiscounted comparison. A label noting that credits haven't been subtracted from `amount` will keep readers from misinterpreting it.